**My test has session A save a memory and session B read it right away. It passed on cloud and fails on self-hosted. Is the write lost?**

More likely it just hasn't arrived yet. Claude Managed Agents cloud sessions see each other's memory changes almost immediately. On a self-hosted environment, each session works on a downloaded copy that the SDK's `EnvironmentWorker` syncs on an interval, 15 s by default. A write from session A becomes visible to a running session B only once both have synced: A uploads the change, then B pulls it down. That typically takes well under a minute. Sync happens after tool calls, so have the test allow for that delay before it expects B to see the new memory.